`/update --comprehensive` is the deep-scan form of the update command in the Productivity plugin for Claude. It scans three places: email, calendar, and chat. The scan serves two purposes, which are surfacing todos that the user missed and suggesting new memories, meaning context about the user's work for the plugin's memory system.

```
/update --comprehensive
```